# Lesson: stopping a worker process versus finishing a session

A self-hosted worker in Claude Managed Agents (beta, header `managed-agents-2026-04-01`) has two kinds of ending, and they are easy to confuse.

**The process ends.** In the Python SDK, `EnvironmentWorker` comes from `anthropic.lib.environments`, and its `run()` method continues indefinitely. A long-running program therefore runs it as a task that signals can cancel. `get_order_status` below is a custom tool declared with `@beta_async_tool` from `anthropic`.

```python
async with AsyncAnthropic(auth_token=environment_key) as client:
    worker = EnvironmentWorker(
        client,
        environment_id=environment_id,
        environment_key=environment_key,
        tools=lambda env: [beta_bash_tool(env), get_order_status],
    )
    task = asyncio.create_task(worker.run())
    loop = asyncio.get_running_loop()
    for signum in (signal.SIGINT, signal.SIGTERM):
        loop.add_signal_handler(signum, task.cancel)
    with contextlib.suppress(asyncio.CancelledError):
        await task
```

**The worker finishes with a session.** This happens when the session ends, when you stop the session's work item, or when the session stays idle for the idle limit. That limit defaults to 60 seconds, while the `cma-sandboxes` Helm chart starts workers with 30 minutes, adjustable through `sandbox.idleTimeout`. After an idle release the session is still open. A new event, such as a user message, leads the same worker or another one to claim it.

**What happens to memory.** On claiming a session, the worker creates `/mnt/memory/<store>/` for each attached memory store. Finishing with the session removes these directories, and so does stopping the worker gracefully. Only local copies disappear. The store retains its memories, and a worker that claims the session after an idle release downloads them again. To learn a directory's exact path, read `mount_path` (Java and PHP `mountPath`, C# and Go `MountPath`) on the session's memory store resource, for example `/mnt/memory/user-preferences/`.